Asked what the team would do if someone abused its model access, a red-team lead named Oluwaseun answers, "We'd message each other and sort it out." Everyone knows roughly who to call, but nothing is written down. The company holds Red Team Access in Anthropic's Cyber Verification Program.

Informal knowledge does not meet the Incident Procedure requirement for that access level. The customer must maintain a documented procedure for suspected compromise or misuse of the grant. It has to cover two actions: credential revocation and seat suspension. The trigger is suspicion, so the procedure applies before a compromise or misuse is confirmed. Oluwaseun writes down how the team revokes a credential and how it suspends a seat, and then keeps that document maintained for as long as the company holds the access level.